**Setting the EFS bucket and key on Google Cloud by API**

*Which API picks the storage bucket and encryption key that Enterprise Frontier Safeguards uses for my Google Cloud project? Can I just set them myself?*

Use the data controls API, added in beta on November 24, 2026. It sets the Cloud Storage buckets and the Cloud KMS keys that Enterprise Frontier Safeguards (EFS) uses for your project on Google Cloud's Agent Platform. EFS is Anthropic's beta Zero Data Retention offering for eligible organizations using Claude's most capable models, and it sends encrypted copies of prompts and responses to a bucket in your cloud account. You can't do this entirely alone: setting either a key or a bucket needs Anthropic's approval.